When every Admin API request you send to set up your own bucket for Enterprise Frontier Safeguards (beta) comes back with an error, there are three things to verify. Confirm that your organization has been given access to Enterprise Frontier Safeguards, that each request includes the beta header, and, if you use an access token, that the token has the `org:admin` scope. Missing any one of these makes the External Storage setup requests, which configure customer-owned storage, return an error.